# Config review: a BigQuery `managedMcpServers` entry for Claude Desktop

An admin who distributes Claude Desktop configuration through MDM, on a third-party inference deployment, submitted this `managedMcpServers` entry for Google's BigQuery MCP server:

```json
{
  "name": "BigQuery",
  "transport": "http",
  "url": "https://bigquery.googleapis.com/mcp",
  "oauth": {
    "clientId": "CLIENT_ID.apps.googleusercontent.com",
    "authorizationServer": ["https://accounts.google.com"]
  }
}
```

**Blocking: `clientSecret` is absent.** The author dropped it because the OAuth client is a **Desktop app** client. Google's token endpoint requires the secret for that client type too, and Google's remote MCP servers offer no dynamic client registration to fall back on. Google doesn't treat a Desktop-app secret as confidential, and the Enterprise Admin Console stores it with the entry for that reason. The corrected version, which also suits a bootstrap server, is:

```json
{
  "name": "BigQuery",
  "transport": "http",
  "url": "https://bigquery.googleapis.com/mcp",
  "oauth": {
    "clientId": "CLIENT_ID.apps.googleusercontent.com",
    "clientSecret": "GOCSPX-YOUR_CLIENT_SECRET",
    "authorizationServer": ["https://accounts.google.com"]
  }
}
```

**Correct as written: the remaining fields.** They match what the Enterprise Admin Console form would hold for the same server: Name `BigQuery`, Transport **Streamable HTTP** (written `"http"` in JSON), the same URL, OAuth set to **Bring your own client** with the Desktop-app client's ID and secret, and Authorization server `["https://accounts.google.com"]`. Keep `authorizationServer` as an array.

**Before rollout: check the network.** A valid entry isn't enough if devices can't reach Google. Confirm outbound HTTPS from user machines to three hosts: `bigquery.googleapis.com`, `accounts.google.com`, and `oauth2.googleapis.com`.